**I already use Claude Code. What does the 101 course teach about day-to-day work?**

*I've had Claude Code installed for a while and don't need the intro material. Which part of Claude Academy's Claude Code 101 is about working habits, and what topics are in it?*

Look at "Daily workflows", the third part of Claude Code 101. It has three lessons. The first is "The explore → plan → code → commit workflow", named for those four steps in that order. "Context management" comes next, and "Code review" closes the part. Lessons on the CLAUDE.md file, subagents, Skills, MCP and hooks are listed separately, in the "Customizing Claude Code" part that follows "Daily workflows".